**Do archived checkpoints from the Access Transparency log get the same signature rules as fresh ones?**

They get a lighter rule. A checkpoint you saved earlier needs just one valid signature from a key that was signing when you saved it. A newly fetched one needs a valid signature from every required key, meaning the keys that Anthropic's Published key fingerprints table lists as signing on the fetch date, minus unsupported algorithms and, before February 12, 2027, ML-DSA-65. On a planned rotation's switch date, require the old or new ECDSA key, whichever the checkpoint names.

To match a key, find the signature line named for your origin whose first 4 decoded bytes equal the key's `key_hash`, then verify the remaining bytes with its `public_key`. The transparency log is in beta, read through the Compliance API.